**SDK pollers by language**

The SDK poller for self-hosted Claude Managed Agents (beta) exists in three languages:

* Python: `work.poller()`
* TypeScript: `new WorkPoller()`
* Go: `environments.NewWorkPoller()`

Each one stands in for `ant beta:worker poll --on-work` when your own code should claim work. The poller watches the work queue and delivers every claimed session to you. The item's `secret` field (Go: `Secret`) holds the per-session credential that the worker authenticates with. Starting the sandbox and getting that secret to the worker are steps your code performs.